Small clock differences between an identity provider and Anthropic are tolerated in Workload Identity Federation on Claude Platform: the time claims `iat`, `nbf` and `exp` each get 30 seconds of leeway. Apart from that allowance, the JWT needs an issue time (`iat`) that is not in the future and an expiry (`exp`) that is still ahead. It also has to include `sub` and be no larger than 16 KiB. These limits govern the token sent as `assertion` in the exchange request.